The Tree-Structured Planning plugin in the Claude marketplace gives coding agents four capabilities, according to its listing. Agents can read TSP plans, where TSP stands for Tree-Structured Planning. They can route implementation work, and they can record progress back to the canvas. The fourth capability runs from code toward the plan: agents can reverse-map code to the nodes that govern it, which the listing calls governing nodes.